Saving 210 system prompt tokens per tool-enabled request, or 182 under the other group of settings, is the result of moving between two Haiku versions on the Claude API. With `tool_choice` at `auto` or `none`, the automatically added tool use system prompt goes from 496 tokens to 286. With `any` or `tool`, it goes from 588 to 406. In each pair, the larger number is for Claude Haiku 4.5 and the smaller is for Claude Haiku 5.5, assuming that the request provides at least one tool.